A trainee estimator at a sheet metal shop is handling her first price negotiation and asks what she should write down each time the quote changes.

The `quote-build` skill in Anthropic's Claude for Manufacturing plugin keeps a change record, a log preserved while a quote is revised in place. It holds five things per revision:

1. The revision number and date, sequential on one quote and not a new reference.
2. What the customer asked for, in their words.
3. What changed in the quote, line by line, old value to new value.
4. Why it changed, meaning the reason and not just the delta.
5. What did not change and was asked about, meaning the concessions that were declined.

The skill says the fourth entry matters most, because someone will later need to know what caused a price to drop.